Error interception in the Claude SDK tool runner (beta), the helper that executes your tools and feeds results back to Claude, relies on one helper whose spelling depends on the SDK:

```
generate_tool_call_response()
generateToolResponse()
```

It lets you inspect a tool result before that result returns to Claude. When the result shows an error, you have two options: stop early, or handle the error yourself. This is an SDK feature, not a Claude API parameter.